**Migration note: replacing the `ant` CLI worker with an SDK `EnvironmentWorker`**

Teams running self-hosted sandboxes for Claude Managed Agents (beta) sometimes move from the `ant` CLI worker to a worker built on the SDK. Shutdown handling changes owner in that move.

| | `ant` CLI | SDK `EnvironmentWorker` |
| --- | --- | --- |
| Handles SIGTERM and SIGINT | Yes, built in | No handlers installed |
| Your job | Nothing | Cancel the worker yourself |

With the CLI, either signal led it to cancel any in-flight tool call, post the error result, and mark the work item `stopped`. After migration, where you place the cancellation depends on how the worker is deployed:

- **As its own process:** register a signal handler that cancels the worker.
- **Inside a webhook server:** cancel it from the shutdown hook that the server already provides. The worker must not take over the server's signals.

Cancellation matters because it triggers teardown. A canceled worker shuts down its running session before it exits, just as it does when that session is stopped on request. For a session with memory stores (files that the worker mounts and syncs), it uploads what is new or changed and removes the store directories. It does not send deletions at this point, so a memory that the agent removed remains in the store unless a previous sync deleted it.

A process that is killed skips all of this and loses unsynced memory edits. Stop the new worker with SIGTERM, and allow time for it to end a tool call and finish uploads before any hard kill.